Two questions are worth asking of an app that runs on Claude Opus 5.5 and is about to upgrade. Does it modify earlier messages, tools, or the system prompt of a conversation? That code can break on Claude Opus 5.6. Does it show thinking summaries live as a sign of activity? Claude Opus 5.6 delivers them once the reasoning is over, so a different progress indicator is needed. With the December 21, 2026 launch, Anthropic supplied a document to finish ahead of the switch: the Claude Opus 5.6 migration checklist.